**Why does my warm-up script keep discarding a one-token answer, and am I paying for it?**

*An old blog post told me to prime the Claude API prompt cache with `max_tokens: 1` and ignore whatever comes back. It feels hacky.*

That post describes the older workaround. The current method is a request with `max_tokens: 0`. The API runs prefill (it processes the prompt), writes the cache at your `cache_control` breakpoint, and returns `content: []` with `stop_reason: "max_tokens"`. Zero output tokens are billed, and there is no single-token reply for your script to throw away, which the `max_tokens: 1` trick always left you with. The normal cache-write charge still applies and appears in `cache_creation_input_tokens`. Change the value to 0, remove the code that discards the reply, and don't send the request with `stream: true`, which `max_tokens: 0` rejects.